**Running self-hosted Claude Managed Agents somewhere other than GKE**

Amazon EKS, Azure Kubernetes Service and other Kubernetes clusters can all host Claude Managed Agents sandboxes. Two prerequisites are common to them: NetworkPolicy enforcement by the network plugin, and the upstream Agent Sandbox controller installed together with its extensions. Ready-made values files, one per cluster kind, ship in the release archive under `kubernetes/chart/examples/`; the one for EKS removes a session's files once it has been idle 7 days. The chart learns the cluster kind from `platform` in `cma-values.yaml`, which takes `eks`, `aks` or `generic`.

```yaml
platform: generic
```